When a QuickBooks user asks Claude to "remind about invoice" or "send a reminder", one skill's description tells Claude to always use it for the job. The payment reminder it sends takes a tone that fits the aging of the invoice. This skill is chase-overdue-invoices, included in the retiring "[Retiring] Intuit QuickBooks" plugin, which leaves the directory on Dec 22, 2026.